"Which MCP server does this agent use?" and "which credential gets supplied for it?" are answered in different places in Claude Managed Agents. The first answer is part of the agent, where the server is declared. The second arrives with the session, when a credential kept in a vault is injected. This arrangement of declaration on the agent plus vault-based injection at the session is the MCP connector.